**The Zoom plugin's Quick Decision Guide for video rendering**

The Quick Decision Guide in the Zoom plugin's Windows Video SDK material (partner-built, in Anthropic's knowledge-work-plugins repository) maps seven use cases to the Zoom Video SDK's two rendering paths. It assigns three to the Canvas API, where the SDK renders to your window: a standard video conferencing UI, a video grid/gallery layout and simple video display. It assigns four to the Raw Data Pipe, where your code receives YUV420 frames: custom video effects/filters, AI/ML video processing, a custom recording format and video compositing.